Oneteam's connector gives Claude two document capabilities on the Oneteam Employee Experience Platform. The first is browsing: Claude sees every document folder as a flat list in which entries are labelled by path. The second is authoring: Claude creates knowledge-base pages from Markdown or HTML. The connector's tools include `list_document_folders` and `create_document_page`.